**Incident review: a history "cleanup" that invalidated thinking blocks on Claude Fable 5.1**

*What the agent did.* A Python coding agent on Claude Fable 5.1 sent a one-line reminder to batch tool calls after every round of tool results. The reminder was a turn-scoped system message: an entry in `messages` with `role: "system"` and `clear_at: "next_user_message"`. This Claude API feature is in beta and works only with the header `mid-conversation-system-clear-at-2026-08-21`.

*The change.* An engineer saw many identical reminders in the array, assumed each one was being billed, and added a step that removed all but the last before every request.

*Why the assumption was wrong.* The API clears a turn-scoped system message as soon as a later user message exists. A cleared copy remains in the array the client sends, but the model never sees it and it adds zero input tokens. Claude Fable 5.1 was already reading only the most recent reminder, so the removal saved nothing.

*Why the change did harm.* Removing an old copy, or rewording it, counts as editing an earlier turn. Every thinking block that came after the edited spot was invalidated.

*The fix.* The removal step was reverted, and the loop now only adds to its history. Old reminders stay exactly as sent, and a new one goes on the end each turn. Assistant turns get the same treatment. Inside the `while True` loop, the content is stored as the API returned it, thinking blocks included, before the exit check runs:

```python
messages.append({"role": "assistant", "content": response.content})
if response.stop_reason != "tool_use":
    break
```